**The Pass result with `.docx`, database, and media files**

**Pass** is the result that skill scanning gives in Claude Desktop 20.10192.0 or later on third-party (3P) when the rest of a skill or plugin passes and the unopened files are Office files that can't hold macros, such as `.docx`, databases, or media files such as `.webp`. There is one exception: this doesn't hold if the file doesn't begin as a file of its type does. Before version 20.10192.0, a skill with these files gets **Caution** instead.